# Questions and answers about monitors in Claude Code plugins

**What is a monitor?**
It is a shell command that a plugin keeps running in the background throughout a Claude Code session. Its printed output is delivered to Claude as notifications, which lets Claude react to a log or a status change that nobody told it to watch.

**Where is one defined?**
Put an array of entries in `monitors/monitors.json` inside the plugin:

```json
[
  {
    "name": "error-log",
    "command": "tail -F ./logs/error.log",
    "description": "Application error log"
  }
]
```

Alternatively, the `experimental.monitors` key in `.claude-plugin/plugin.json` accepts that array inline or a path to a JSON file. When present, it is read instead of the default file.

**Which directory does the command run in?**
It runs in a shell whose directory is the session's current working directory.

**Is it sandboxed?**
No. The command runs outside the sandbox and has the user's full permissions.

**Will it run under `claude -p`?**
It won't. Non-interactive mode with the `-p` flag doesn't start plugin monitors.

**Does disabling the plugin stop it?**
Not during the same session. Monitors that are already running continue until the session ends.

**Is there a minimum Claude Code version?**
In some setups there is. Claude Code v2.1.310 or later is required on Microsoft Foundry, Google Cloud's Agent Platform, Claude Platform on AWS or Amazon Bedrock, or when either `CLAUDE_CODE_DISABLE_NONESSENTIAL_TRAFFIC` or `DISABLE_TELEMETRY` is set. The requirement applies when feature-flag fetching is off.